**On a pre-4.6 Claude model, I set `BudgetTokens` to 500 in one C# request and equal to `MaxTokens` in another. Are those values allowed?**

Neither one is. Claude models older than 4.6 enable thinking through a fixed budget, and in the Anthropic C# SDK that budget has two limits: the minimum is 1024, and it must be strictly less than `MaxTokens`. Your first value is below the floor, and your second is not smaller than `MaxTokens`. A valid pair of properties on `MessageCreateParams` looks like this:

```csharp
MaxTokens = 16000,
Thinking = new ThinkingConfigEnabled { BudgetTokens = 1024 },
```

Keep this form for older models only. It is deprecated on Opus 4.6 and Sonnet 4.6, and it returns a 400 on Fable and Mythos 5/5.1/5.2, Opus 4.7+ and Sonnet 5+.